Claude Opus 5.5 can carry out investment due diligence on SEC filings, clinical trial protocols and patent documents in a single pass. Given a biotech company's 10-K, 10-Q, proxy, trial protocol and patent filings, Opus 5.5 evaluates the science, models the financials and reasons through how the documents depend on one another. Claude acts as a research tool in this work and is not a financial advisor, so anyone making an investment decision should consult a qualified financial professional.